**Q: How are the two agents wired together in the road trip planner quickstart?**

Through a roster in the planner's frontmatter. The "Road trip planner" agent declares itself a coordinator and names the reviewer's file:

```markdown
# agents/roadtrip-planner.md
---
name: Road trip planner
model: claude-sonnet-5
multiagent:
  type: coordinator
  agents:
    - ./plan-reviewer.md    # ant apply sends {type: agent, id, version}
---
```

The "Plan reviewer" is a second stored Claude Managed Agents agent, defined in `agents/plan-reviewer.md`, and it runs `claude-opus-5`. When the `ant` CLI's `ant apply` command processes these files, it creates the reviewer first and then turns the roster path into `{type: agent, id, version}`. One session ends up using two models: `claude-sonnet-5` drafts the plan and `claude-opus-5` checks it.